**Q: We still run a research preview MCP tunnel in claude.ai. Is it about to break, and what should I look at before migrating?**

A research preview MCP tunnel in claude.ai (Claude Enterprise) keeps working. Before you start the migration, check four things:

1. **Access:** Confirm that your organization has access to MCP tunnels, since research preview access doesn't carry over.
2. **Tunnels API key:** If you installed with one, have an Owner or Primary Owner revoke it first.
3. **IP allowlist:** It applies to connect tokens, so an install that uses a connect token needs an entry.
4. **Beta token:** On release 3.0.0 or later, don't rotate it for an upgrade, because that disconnects the tunnel clients using it.

After those checks, follow the migration path that matches the banner or token on the tunnel's page in **Organization settings > Tunnels**.